**Briefing: Buying Chainguard Through Claude Marketplace**

**What it is.** Claude Marketplace lists Chainguard under software supply chain security and marks it "Powered by Claude." In Chainguard's own words, it is "the trusted source for open source," and it says it is built for two kinds of users: engineers and AI agents.

**What it provides.** The listing says Chainguard gives both groups "hardened, trusted, and production-ready artifacts." It also describes a service in which Mythos, working with a harness (a test setup) from Chainguard, hunts for exploitable vulnerabilities in a customer's application.

**Why organizations use it.** The listing gives three reasons:
- They want to prevent AI supply chain attacks.
- They want to increase engineering velocity and reduce toil.
- They want to maintain continuous compliance.

**Who checks the output.** Results from the Mythos vulnerability hunting pass through a person first. Chainguard promises "human review on every fix": one of its engineers reviews and approves every fix and every report before a customer receives it.

**How the purchase works.** Chainguard can be bought through Claude Marketplace. Organizations that have an Anthropic commitment can put a portion of it toward the purchase, on the condition that they are eligible. Only part of the commitment is described as usable in this way, and the listing invites organizations to contact the team to find the right path.